Attestation values in Security posture, a page in claude.ai, come from a set of three: Completed, Accepted risk, or Failed. The attestation itself is the record of how an organization stands on a security control, and the value is one of the fields that Anthropic stores for it. Other fields sit beside it, including the control, when the attestation was made and the account of the person who attested.